**To save money I gave my strong agent a weaker model as its advisor, and the create call returned 400. Why so early? No session has even run.**

Claude Managed Agents (beta) validates the agent-advisor pairing when the agent is saved, so a bad combination fails before any session starts. The advisor is the model that the primary thread consults for guidance, and it has to pass two checks. First, it must meet a minimum capability bar. Second, the agent's own model must not be more capable than it. A weaker advisor under a stronger agent breaks the second rule, which explains your 400. Choose an advisor at least as capable as the agent's model; it does not need to be stronger, because equally capable models can pair.